**For the last check in Binder Gauntlet, I just rerun my best screening predictor with extra seeds, right?**

No: the extra seeds are correct, but the predictor has to be a different one. In the step catalogue of Binder Gauntlet, the binder design guide in Anthropic's anthropics/life-sciences repository, step 6 is a final GPU pass with a held-out predictor, meaning the structure predictor you did not use anywhere in steps 3–5 (complex re-prediction, scoring and the in-loop checks). You put the thirty or so selected designs into one FASTA file, run that predictor with more seeds than the screen used, and write the output to `predictions/final/`. After that, step 4, which is scoring, pose agreement and clustering, runs one more time over the `predictions/final/` folder.